`@anthropic-ai/bedrock-sdk`, `@anthropic-ai/vertex-sdk`, `@anthropic-ai/foundry-sdk`, `@anthropic-ai/aws-sdk`, and `@anthropic-ai/google-cloud-sdk` are TypeScript packages that depend on `@anthropic-ai/sdk`. Their v1 releases need v1 of `@anthropic-ai/sdk`, and their earlier releases need a version below 1. When upgrading `@anthropic-ai/sdk` to 1.0.0 for Claude API version `2026-10-21`, move any of these five to v1 in the same upgrade. Leaving one behind makes the package manager install a second, older copy of `@anthropic-ai/sdk` for it. Amazon Bedrock calls to models numbered 4.6 or lower should stay on their current SDK version.